**My Python agent makes dozens of tool calls to Claude. How do I find out how many tokens each step uses, and the total for the run?**

Each message yielded by the Anthropic Python SDK's beta tool runner carries that turn's counts in `message.usage.input_tokens` and `message.usage.output_tokens`. Print them as they arrive and add them to running totals, as the Claude Cookbook tutorial on automatic context compaction (November 24, 2025) does. In this example, `runner` is the object returned by `client.beta.messages.tool_runner(...)`:

```python
total_input = 0
total_output = 0

for message in runner:
    total_input += message.usage.input_tokens
    total_output += message.usage.output_tokens
    print(message.usage.input_tokens, message.usage.output_tokens, total_input)

print(f"Total tokens: {total_input + total_output:,}")
```

The per-turn input figure shows how large each request has become, and the cumulative figure shows what the run has consumed so far.